Thinking block clearing joined context editing, the Claude API feature that manages conversation context automatically, on October 28, 2025. It enabled automatic management of thinking blocks and carried this identifier:

```
clear_thinking_20251015
```

The addition expanded a feature that had launched in beta on September 29, 2025, when it supported clearing older tool results and calls as a conversation approached token limits.